Marguerite manages several hundred laptops, and Claude Code updates reach them at different times. She has been keeping two versions of her policy file, worried that an older client would choke on a lock name it had never seen and throw out the whole file.

One file is enough for this key. The managed setting `strictPluginOnlyCustomization` takes an array of surface names, the kinds of customization to block from user and project sources: `"skills"`, `"agents"`, `"hooks"`, and `"mcp"`. When Claude Code meets a name in that array that it doesn't recognize, it ignores the name and does not fail the settings file. Marguerite can therefore add a new surface name to `managed-settings.json` before every client has updated. A client that doesn't know the name yet simply ignores that entry.